**Letting Claude Code read the real error, not a summary of it**

When a build breaks, you could retell the failure in your own words, but then Claude Code works from your account and not from the original output. Hand over the material itself: errors, logs, screenshots, and plan output can all be pasted into the prompt directly. For something saved in a file, type `@` to reference it, as in `why is the build failing? @build.log`. The Claude Code prompt library names this approach "Give it the artifact."